**Q: The restore of our self-hosted Claude Managed Agents database went fine, so I'd like to change workspace retention from 0 back to normal today. Any reason to wait?**

Yes. Wait until your usual limit has passed since the restore, and on some older releases, also until you upgrade again. Sessions idle for longer than the limit then lose `/workspace`, so first reset the idle time of sessions that you unpaused.

Then edit the files of whichever release is running at that time, setting `CMA_SANDBOX_WORKSPACE_KEEP` or `dispatcher.retentionDays` to each value you noted earlier. Where you noted none, remove the setting from `.env` so that the default applies. On Kubernetes the default is `0`, so leave it in place.